# Annotated Terminal Session: Clearing a Helm MCP Tunnel from a Cluster

The commands below decommission an MCP tunnel on Claude Platform (research preview) whose stack was installed with Helm as the release `mcp-tunnel` in the namespace `mcp-tunnel`.

```bash
helm uninstall mcp-tunnel -n mcp-tunnel
```

*Note 1.* This stops the tunnel stack. Helm operators have one stop command to remember, because it is identical for planned teardown and for a suspected breach. Docker Compose operators have two: `docker compose down` when the removal is planned, and `docker compose down --timeout 0` when a breach is suspected.

*Note 2.* The next step happens away from the terminal. Archive the tunnel from the **MCP tunnels** list in the Claude Console.

```bash
kubectl -n mcp-tunnel delete secret \
  mcp-tunnel mcp-tunnel-token mcp-tunnel-cert \
  --ignore-not-found
```

*Note 3.* Three Secret names appear because there are two setup flows. With programmatic access, the setup component created one Secret that carries the release's name, here `mcp-tunnel`. Without programmatic access, the operator created `mcp-tunnel-token` and `mcp-tunnel-cert` by hand. The `--ignore-not-found` flag lets the single command delete whichever of them exist.

*Note 4.* These Kubernetes Secrets are where a Helm deployment keeps its credentials. For as long as a tunnel is in service, its private keys and tunnel token should be protected at rest under the organization's secrets-management practices. The Compose counterparts are the `data/` directory for private keys and certificates, and either `data/tunnel-token` (programmatic flow) or the shell environment (manual flow) for the token.